**Q: CREparser Lease Abstraction for Claude is just one piece, the connection to CREparser's server, right?**

No, the plugin has two components. The Claude marketplace listing for CREparser Lease Abstraction names both under "What's included." The first is Creparser Leases, which connects to mcp.creparser.com, and that is the connection you have in mind. The second is called lease-abstraction. The listing describes it as abstracting and reviewing commercial real estate lease PDFs and amendments using CREparser, producing key terms, rent schedules, critical dates and risk flags.